**Error: extended thinking not supported**

```text
"thinking.type.enabled" is not supported for this model. Use "thinking.type.adaptive" and "output_config.effort" to control thinking behavior.
```

This message, a 400 `invalid_request_error` from the Claude API, says that the request asked for extended thinking (the deprecated fixed budget set with `budget_tokens`) on a model that doesn't have it. Resolve it by migrating the request: move it to adaptive thinking and control thinking behavior with effort.